Stripping thinking blocks from earlier assistant turns looks like a way to save tokens, but on Claude Sonnet 5.5, Claude Haiku 5.5, Claude Opus 5.5 and Claude Fable 5.2 it can backfire with a failed request or a higher output token count. Send those turns back unmodified. Compaction adds a special case: turns retained after the summary have separate rules for whether their thinking is returned or removed, and failure remains possible there. All of this applies to Claude models with preserved thinking.